A general counsel joining a family-owned logistics firm finds that its board records have followed one layout for years. He worries that a drafting assistant will hand back a one-size-fits-all document.

Step 4 of the board-minutes skill, in the corporate-legal plugin of Anthropic's claude-for-legal repository, addresses this. It tells Claude to draft in the house format, meaning the company's own style of minutes, and not to default to a generic format. The house format is stored in this file:

```
~/.claude/plugins/config/claude-for-legal/corporate-legal/CLAUDE.md
```

The template is the user's seed minutes, the company's own minutes from which the format was learned. Claude is to replicate four features of them: the structure, the header, the resolution language and the level of discussion detail. If the file holds no minutes format, the skill says to run cold-start, the plugin's setup interview, first.